Last October, a party supply shop run by Gwen held a half-price sale on balloons. This year, comparing against those weeks suggests she should order at four times her current rate, and she would rather not find that baked into a purchase order unannounced.

The inventory-planner skill in Anthropic's Small Business plugin guards against this. Its seasonality reference tells Claude that any seasonal factor (the multiplier computed from last year's sales) above 3x or below 0.3x gets shown to the owner rather than applied silently.

According to the reference, factors that extreme usually mean a promotion, a stockout, or a one-time event in last year's data rather than a real season. Gwen's 4x is over the 3x line, so Claude is to put it in front of her first. She knows about the sale and can say the figure does not reflect normal October demand.